An engineer at a travel company has one question about a plugin and another about an MCP connector, both submitted to the Claude directory. He is drafting a single email and doesn't know where to send it.

Anthropic uses a separate channel for each kind of submission. For the plugin bundle, he opens the plugin in the developer portal at claude.ai/directory/manage, opens its menu, and selects **Get help** or **Contact Anthropic**. He can also email `directory@anthropic.com`, though replies there can be delayed.

For the MCP connector, the channel is email to `mcp-review@anthropic.com`. He therefore splits his draft in two, sending the plugin question through the portal menu and the connector question to `mcp-review@anthropic.com`.